**Q: I'm building my first Model Context Protocol server with authorization. If I meet every MCP-specific security rule, am I done?**

No, there is a second set of obligations. The Model Context Protocol (MCP) authorization specification, version 2026-07-28, lists security requirements that implementers MUST consider when building MCP clients and servers, covering topics such as token audience validation, token theft, communication security and redirect handling. On top of those, implementers MUST follow the OAuth 2.1 security best practices set out in OAuth 2.1 Section 7, "Security Considerations". The obligation covers people building clients as well as people building servers. Review your implementation against both the MCP requirements and OAuth 2.1 Section 7.